Partners of a greeting-card text service post JSON to a webhook, and the Ruby handler forwards a free-form "options" object from that JSON into the Claude request as additional body fields. The handler fixes `max_tokens` at 1024, so the developer believes partners can't change it.

They can. In the Anthropic Ruby SDK, entries in `extra_query`, `extra_body` and `extra_headers` override any documented parameter with the same name. A partner who includes `max_tokens` in the forwarded object replaces the handler's value. For security reasons, these options are for trusted input data only.

The fix is to stop forwarding and build the extras from values the service controls:

```ruby
anthropic = Anthropic::Client.new
anthropic.messages.create(
  max_tokens: 1024,
  messages: [{role: "user", content: "Hello, Claude"}],
  model: :"claude-opus-5-6",
  request_options: {extra_body: {my_body_parameter: "example"}}
)
```